`tags` is returned by each of the three local session endpoints in the Claude Compliance API: list, retrieve and messages. These endpoints, open only to Claude Enterprise organizations, cover sessions that run on users' machines. The object uses the same format as the `tags` object on a chat:

```json
"tags": {
  "cost_code": "CC-4410"
}
```

If the API can't read the tags of even one session, the entire request fails with a 503 error. Retry that request with backoff.